A vendor of library catalog software deploys on whichever cloud each customer already uses. Its assistant has to call the vendor's own search function, and the architect wants to know where that works and through which API.

The feature is custom tools, meaning tools the developer defines, and every Claude model supports them. What varies is the API on each platform.

Both the Messages API and Managed Agents offer custom tools, for all models, on four platforms: the Claude API, Amazon Bedrock, Claude Platform on AWS, and Claude Models on Google Cloud (Anthropic managed).

On three others, availability is listed for the Messages API alone: Amazon Bedrock (bedrock-runtime), Claude Models on Google Cloud (Google managed), and Microsoft Foundry.

Since the Messages API is available on all seven, defining the search function in the request's `tools` parameter is the design that covers every one of these customers.